Federated tokens for a newly created service account meet the membership requirement in an Anthropic organization's default workspace with no added step, because every service account implicitly belongs there. Acting in any other workspace requires adding the account as a member first. The Workload Identity Federation requirement behind both cases is service account workspace membership: a token acting as that non-human identity cannot act in a workspace the identity has not joined.